**Both `max_tokens` and `model_context_window_exceeded` sound like "too big." Same fix for each when compacting?**

They point at opposite ends of the request. In Claude's on-demand compaction (beta, `compact-2026-09-04` header), either `stop_reason` arrives on a 200 response with no summary.

- `"max_tokens"` is an output problem: the summary got cut off. Resend with a higher `max_tokens`. That limit also covers any thinking before the summary. Claude Opus 5.6 writes long summaries, so allow at least 16,000 there, or at least 64,000 with streaming at `xhigh` or `max` effort.
- `"model_context_window_exceeded"` is an input problem: the summarization prompt had no room. Resend with shorter `instructions` or with fewer messages.

You can also carry on without a summary and compact later.